**Q: How many months should I budget for an AI agent at a financial institution?**

It depends on the risk category of the use case, and Anthropic's financial services guide to building autonomous AI agents suggests categorizing it first in order to scope effectively. The guide gives three ranges:

- A low-risk internal agent, such as a research assistant or back-office automation, takes 4-5 months.
- A medium-risk customer-facing agent, such as a service chatbot or account opening, takes 6-9 months.
- A high-risk trading or advisory agent, such as portfolio management or trade execution, takes 9-12 months.

By those figures, a service chatbot falls in the middle band and trade execution in the longest one.